Only the final request of each session gets saved by a 3D-printing troubleshooter, on the theory that it contains the whole history. When reasoning starts vanishing on Claude Mythos 5.2, that log can't show which turn changed.

Diagnosing preserved thinking (the Claude API check binding each `thinking` block to the `system` prompt, `tools` and messages before it) means comparing consecutive requests, so all of them are needed. The capture format is:

- one conversation per `.jsonl` file;
- one request body per line;
- every request, in send order;
- assistant turns with their `thinking` blocks and `signature` values exactly as the API returned them.

A file in that layout goes straight into the diff script, which reports `MATCH` or `MISMATCH` for each consecutive pair:

```text
python3 shared/preserved-thinking-migration/prefix_diff.py captures/conversation-0001.jsonl
```